Sanjay wrote a minimal MCP client for an analytics job and skipped the extra headers, reasoning that the region already sits in the JSON body. The server refuses each call to `execute_sql`.

The refusal is correct behavior in the Model Context Protocol (MCP) Streamable HTTP transport, version 2026-07-28. The tool's `inputSchema` annotates `region` with `"x-mcp-header": "Region"`, which designates that parameter to be mirrored into an HTTP header. Whenever an annotated parameter has a value, the client MUST include the `Mcp-Param-{Name}` header, and the server MUST validate that it matches the body. A client that leaves the header out while the value is in the body is non-conforming, and the server MUST reject its request.

With `"region": "us-west1"` in the arguments, Sanjay adds the matching line to the POST:

```http
Mcp-Param-Region: us-west1
```